Farid, a platform engineer, likes that his Spring application in Java creates its tool-server connections automatically, but he wants to adjust the generated clients in code. His first thought is to abandon the starter and construct every client himself.

Spring AI's client for the Model Context Protocol (MCP) offers a hook for this: customizer beans. It accepts two forms, `McpClientCustomizer<McpClient.SyncSpec>` and `McpClientCustomizer<McpClient.AsyncSpec>`, matching the sync and async kinds of client. Farid's application follows the Brave Search chatbot example, which sets `type: SYNC` under `spring.ai.mcp.client`, so he declares a bean of type `McpClientCustomizer<McpClient.SyncSpec>`. A colleague working with async clients would use the `McpClient.AsyncSpec` form. He keeps `spring-ai-starter-mcp-client`, which still creates the clients from his server configuration.